The Chatbase MCP server, Chatbase's official Claude connector, includes nine tools that concern agents, the AI support chatbots in a Chatbase workspace. Their names cover listing, fetching, creating, cloning, updating and deleting agents, plus styles, automatic retraining and analytics. Delete is off by default in the connector's permissions.

```
chatbase_list_agents
chatbase_get_agent
chatbase_create_agent
chatbase_clone_agent
chatbase_update_agent
chatbase_update_agent_styles
chatbase_update_agent_auto_retrain
chatbase_delete_agent
chatbase_get_agent_analytics
```